A team lead onboarding a junior developer to a Windows video-calling product wanted to hand over a fixed sequence of checks, so that the newcomer would not jump between guesses whenever a call failed.

The Zoom plugin's Video SDK Windows 5-Minute Preflight Runbook, kept in anthropics/knowledge-work-plugins, is organized as eight numbered parts:

1. Confirm integration surface.
2. Confirm required credentials.
3. Confirm lifecycle order.
4. Confirm event/state handling.
5. Confirm cleanup and upgrade posture.
6. Quick probes.
7. Fast decision tree.
8. Source checkpoints.

The first five parts confirm that the Zoom Video SDK integration is set up correctly. Part six tests join, media and rejoin behavior, part seven maps symptoms to likely causes, and part eight lists the official and raw documentation. The lead can ask the developer to go through all eight in order before deep debugging.